Three tool names in one Claude marketplace listing contain `get_server_instructions`: the unprefixed version, `Search-get_server_instructions` and `Analytics-get_server_instructions`. The repetition reflects a split into a Search group and an Analytics group, marked by the prefixes `Search-` and `Analytics-`. The unprefixed version stands outside both, with `list_skills` and `get_skill`, as a general tool. This arrangement belongs to Trellis, the plugin for trial court litigators.